An engineer scaling a webhook server to several worker processes spots a 503 in the logs and worries that repeated deliveries could run the same agent job twice.

In the anthropics/claude-quickstarts Daytona demo, `daytona_webhook.py` deduplicates deliveries on the event ID in the process's own memory, tracking "handled" and "in flight" separately. A retry that arrives while the queue is still being drained gets a 503, which explains his log line. The retry of a delivery that raised an error is processed from scratch.

With several workers, a retry may land on a different one. Nothing depends on the deduplication, though: claiming a work item is atomic on the server, and a session's Daytona sandbox is get-or-create.